Rerunning skill registration with claude.ai carries a risk: it stores another identical version, normally served immediately, and members can lose the plugin through content scanning. The rerun happens by uploading unchanged files again, and neither `x-should-retry: false` nor an unfinished `processing` scan should prevent it. A version upload is simply repeated after any `retry-after` delay, its first copy being `details.plugin_version_id`. A newly created plugin instead receives the files as a version of `details.plugin_id`, because creating it again yields `409 plugin_name_taken`. This is how the Claude Plugins API error `registration_pending` is handled.